# Design Note: Assigning Admin Roles in Claude Enterprise

**Context.** Every member of a Claude Enterprise organization holds a role, and roles gate each action in organization settings. The built-in roles are Primary Owner, Owner, Admin, and User, and an organization can also define custom roles. This note does not list what each built-in role can do, because those capabilities shift as the product evolves. The Roles and permissions help article has the current matrix.

**Decision 1: least power.** Each admin receives the least-powerful role that covers their job.

**Decision 2: a reserved Primary Owner.** Some actions can be performed by the Primary Owner and by no other role. The person who holds it stays out of day-to-day admin duty.

**Decision 3: two Owners before single sign-on.** At least two members get the Owner role before single sign-on is configured. The risk is a group sync that is set up wrongly and removes the admin team's access to the settings needed for the repair. How the role is granted depends on whether the identity provider (IdP) supplies role mappings:

- *Without IdP role mappings,* the Owners are assigned directly by name rather than through a group, so a sync error can't take their access away.
- *With IdP role mappings,* the same people join the group mapped to Owner before the mapping is saved.

**Recovery path.** After mappings are turned on, a direct assignment alone won't restore lost access. The Primary Owner is never auto-removed and is the only one who can restore it.